`singlestore-integrations` is a skill included in the SingleStore plugin for Claude Code, which SingleStore made and lists in the Claude plugin marketplace. It is meant for two situations. The first is when a user wants to connect an app, driver, ORM, framework or tool to SingleStore. The second is when a user asks how a specific connector works.